The customer-managed key (CMEK) attached to a Claude Platform workspace can't be detached or exchanged for another key. A CMEK is a key you hold in AWS KMS, Google Cloud KMS, or Azure Key Vault that Anthropic uses to encrypt your data, and attaching it is a permanent step. To use a different key, create a new workspace with that key and move your traffic to it. Access to customer-managed keys comes through Enterprise Frontier Safeguards, which is in beta, or through Enterprise Data Controls.